**Questions and answers about ICD-10 Codes in Claude**

*Who is Claude's ICD-10 connector meant for?*
Six groups are the intended users of this connector for the 2026 ICD-10-CM diagnosis and ICD-10-PCS procedure codes: medical coders and health information management professionals; revenue cycle management teams and billing specialists; Clinical Documentation Improvement (CDI) specialists; healthcare IT and electronic health record (EHR) integration teams; medical auditors and compliance officers; and healthcare data analysts and population health teams.

*Our company has a Team or Enterprise plan. Who adds it?*
An Organization Owner does. The Owner navigates to Organization settings > Connectors, browses the available connectors with the Add button, finds ICD-10 Codes and adds it for the team.

*What does an individual Claude user do?*
Open ICD-10 Codes in the connectors directory and connect it to Claude.

*How does it help a billing team reduce denials?*
The team can validate codes before submitting claims. The `validate_code` tool checks that a code exists in the database and confirms whether it is valid for HIPAA-covered transactions. It also tells billable codes apart from category headers, which only group other codes. A typical prompt is "Is E11.9 valid for HIPAA transactions?"

*Can an analyst or auditor browse diagnoses without a specific code in mind?*
Yes. The `get_by_category` tool navigates diagnosis codes at two levels. A single letter selects a chapter, such as "E" for Endocrine diseases. Three characters select a category, such as "E11" for Type 2 Diabetes. A prompt at the category level could be "What ICD-10 codes exist in the category E08 for diabetes due to underlying condition?"